**`claude daemon status`**

`claude daemon status` is a diagnostic command in the Claude Code CLI for the supervisor, which hosts background sessions. It prints four pieces of information about the supervisor: its state, its version, its socket directory and its worker count. When the supervisor isn't running, the command exits with code 1.

```bash
claude daemon status
```